**How to filter the `anthropic_beta_deployments` data source**

The `anthropic_beta_deployments` data source belongs to the Anthropic Terraform provider (`anthropics/anthropic`, in public beta) and returns Claude Managed Agents deployments in its read-only `items` list. Each of its arguments is optional, so add only the filters that you need.

1. Narrow the list to one agent by setting `agent_id` to that agent's ID.
2. Bound the creation time. `created_at_gte` keeps deployments created at or after a time, and `created_at_lte` keeps those created at or before a time. Both bounds are inclusive, so a deployment created exactly at a bound is returned.
3. Choose a state filter. Set `status` to `active` or `paused`, or omit it to get both. Archived deployments are excluded unless `include_archived` is true, because that Boolean defaults to false. The `status` and `include_archived` arguments cannot be combined in one block.
4. Add beta header values if you need them. The data source always sends `managed-agents-2026-04-01` in the `anthropic-beta` header. The `betas` argument, a List of String, supplies values that go out in addition to that one and to the provider's own `betas`.

This configuration lists the active deployments of one agent within a creation window:

```hcl
variable "agent_id" { type = string }
variable "window_start" { type = string }
variable "window_end" { type = string }

data "anthropic_beta_deployments" "window" {
  agent_id       = var.agent_id
  created_at_gte = var.window_start
  created_at_lte = var.window_end
  status         = "active"
}
```

The one argument left, `max_items`, limits how many deployments are fetched.